When five minutes, the default lifetime for automatically cached Claude prompts, is too short for the gap between requests, the cache can be kept for one hour instead. The longer duration costs twice the base input token price for written tokens. It is requested by adding `"ttl": "1h"` to the automatic caching field at the top level of the Messages API request body: `{ "cache_control": { "type": "ephemeral", "ttl": "1h" } }`.